**Where to find token usage for a tool loop**

Token counts for a Messages tool runner loop in the Anthropic SDK are found per request in OpenTelemetry, on the `anthropic.messages.create` span that each request in the loop generates. A dashboard or query that looks for usage on the parent of those spans finds nothing, because that parent, `anthropic.messages.tool_runner`, carries no usage attributes at all.